**Ticket triage: four feature requests for an admin tool on Claude Platform on AWS**

Our internal tool manages a Claude deployment on Claude Platform on AWS, where only a subset of the Admin API is offered. Each request below was checked against that subset.

**Request 1: accept a Console Admin API key at login.** Declined. On this platform the tool must use the platform's credentials and base URL. The same rule holds on Claude Models on Google Cloud (Anthropic managed), where the target is the organization-level base URL.

**Request 2: create and archive workspaces from the tool.** Accepted. `/v1/organizations/workspaces` supports create, get, list, update and archive on AWS.

**Request 3: add a page for external keys.** Accepted. External keys are customer-managed encryption keys (CMEK), handled at `/v1/organizations/external_keys` with register, get, list, update and delete. Attaching a key to a workspace validates it, so the page should present validation as part of the attach step. A Google Cloud version would differ: keys are created there, and verification and attachment follow the CMEK setup for Google Cloud KMS.

**Request 4: show and edit rate limits.** Declined. The Rate Limits API reads the limits of an organization and its workspaces and sets workspace limits, but its endpoints are absent from the AWS list. Member, invite and API key endpoints are absent too.

**Unused capacity.** Three supported areas have no ticket yet:

- telemetry destination endpoints
- get and update on `/v1/organizations/compliance_settings`, which read and change the Compliance API setting
- the beta Usage and Cost Analytics endpoints, `/v1/organizations/analytics/usage` and `/v1/organizations/analytics/cost`